Reuse of a long venue guide stopped overnight in a wedding-planning assistant. The only edit that day was tiny: someone added the current time to the first line of the instructions, ahead of many pages of unchanged text.

That small edit is enough, because Claude API prompt caching is a prefix match. A change of even one byte anywhere in the prefix invalidates everything after that point, however much of the later text is identical. This TypeScript SDK request differs near its start on every call:

```typescript
const response = await client.messages.create({
  model: "claude-opus-5-6",
  max_tokens: 16000,
  cache_control: { type: "ephemeral" },
  system: `Time: ${Date.now()}\n${venueGuide}`, // changes each call
  messages: [{ role: "user", content: "Which hall seats 120?" }],
});
```

Removing the timestamp and sending `system: venueGuide` makes the prefix stable again. The developer can confirm by logging `response.usage.cache_read_input_tokens`, the tokens served from cache. A zero across repeated requests meant to share a prefix shows that something in it still varies.